**A state model for scheduled deployments**

In Claude Managed Agents (beta header `managed-agents-2026-04-01`), a scheduled deployment fires an agent on a cron schedule, and each firing creates a session. It helps to picture the deployment in one of three conditions: following its schedule, paused, or archived. Four SDK actions operate on it, each with a matching HTTP endpoint.

| SDK call | HTTP request |
|---|---|
| `client.beta.deployments.pause(id)` | `POST /v1/deployments/{deployment_id}/pause` |
| `client.beta.deployments.unpause(id)` | `POST /v1/deployments/{deployment_id}/unpause` |
| `client.beta.deployments.archive(id)` | `POST /v1/deployments/{deployment_id}/archive` |
| `client.beta.deployments.run(id)` | `POST /v1/deployments/{deployment_id}/run` |

*Paused* can be entered and left. The `paused_reason` field tells you how the deployment got there. After an explicit `pause` call it reads `{"type": "manual"}`. When the platform paused the deployment because session creation hit an unrecoverable error, such as an archived environment or vault, `paused_reason.error.type` repeats the `error.type` of the run that failed. A pause holds back only the scheduled triggers still to come, so a session that is already working carries on.

*Archived* has no exit. The schedule ends and the deployment accepts no further modification. Three paths lead there:

1. You call `archive` on the deployment.
2. You archive the deployment's agent, which archives the deployment in that same operation.
3. You delete the agent, and the next scheduled trigger finds it missing and archives the deployment at that moment.

Because only one of the two stopped conditions can be undone, any stop that might be temporary belongs to `pause`.